**Questions and answers about Legora's MCP server for Claude**

*What does the Legora MCP server support?*
MCP is short for Model Context Protocol, and the server is the part of the Legora plugin that connects Claude to Legora. The plugin's listing on the Claude marketplace says that the server handles legal questions as well as jurisdiction-scoped research, which is research limited to a given legal jurisdiction.

*Does the listing attach any condition to that support?*
Yes. The server is described as using Legora's legal research capabilities "where available." The phrase limits the claim to cases in which those capabilities are on offer.

*What form does a reply take?*
When Claude asks Legora a question, the listing says that it can receive a grounded answer in text, accompanied by links.

*Where do the links go, and why are they included?*
They lead back to Legora. The listing gives their purposes as "citations, source review, and auditability," so the answer comes with a route to the material behind it.

*How many tools does the plugin list?*
One. A tool is a named action that Claude can call through a plugin, and the only entry under Tools for Legora is `ask_legora`.

*Whose description is this?*
These points come from the Legora plugin page at claude.com/marketplace/plugins/legora, and they reflect how that page presents the plugin.